**Q: I'm using the exam-forecast skill from Anthropic's law-student plugin. Can I ask it to leave off the banner at the top so my notes look cleaner?**

No. The exam-forecast skill, part of the law-student plugin in Anthropic's claude-for-legal GitHub repository, tells Claude to put this header verbatim on the first line of every forecast, both in chat and in the saved file:

```
STUDY NOTES — NOT LEGAL ADVICE
```

Claude is instructed not to omit, rephrase or relocate it. According to the skill, the header is not a disclaimer that a student can ask to drop. It is the output's identity, and it keeps the forecast from being mistaken for a predicted exam or for legal advice.